**My Swift app lets Claude search and fetch web pages through Apple's framework. Can I restrict which sites it touches, or cap how often it does this?**

Both are possible. In the Claude for Foundation Models Swift package (beta), `.webSearch` and `.webFetch` are server tools, meaning they run on Anthropic's infrastructure. Each accepts two optional settings.

The `domains` filter takes either `.allowing([...])`, an allow list, or `.blocking([...])`, a block list. The `maxUses` setting limits the number of uses:

```swift
ClaudeLanguageModel(
  name: .sonnet5,
  auth: auth,
  serverTools: [.webSearch(maxUses: 5)]
)
```

Both settings are given on the tool inside `serverTools:`, and you can leave either one out.